# Questions and answers: speeding up a Claude API agent loop

An agent loop alternates between calls to Claude and the tools that Claude asks the application to run. These answers cover time lost inside that loop.

**Our logs show long gaps between model calls. What fills them?**
If slow tools fill them, run independent read-only tool calls concurrently, start each one as it finishes streaming, cache repeated calls, and add timeouts. Be careful with tools that have side effects or must run in order. Near-instant tools leave little to gain, so skip them.

**One custom tool takes several minutes. Is concurrency the answer?**
For a custom tool that runs for minutes, reach for async tools. If the tool has side effects or belongs in a sequence, its output has to be handled safely.

**The tools are quick, but each task makes dozens of calls to Claude. What then?**
Reduce the count. The application can prefetch data it already knows, return more in each call, take steps away from the model and do them in code, or use programmatic tool calling. Two costs need watching: prefetching can push back the first output the user sees, and larger pages mean more input tokens.

**The agent handles three unrelated subtasks in sequence. Can they overlap?**
Yes. Subagents can run side by side, and each can have its own model and effort setting. Cost can rise, since every subagent reads its own context.

**Will parallel subagents at least share the prompt cache?**
Requests sent together don't share a cache, so leave that saving out of the estimate.

**How do we confirm that any of this helped?**
Time the current setup beside the changed one in the same run, on the same tasks and from the same client, and check quality on the eval.